# Onboarding note for engineers joining a team with ZDR on the Claude API

Welcome. Our organization has a legacy zero data retention (Legacy ZDR) arrangement for the Claude API, and four points about it affect daily work.

**What the arrangement promises.** After the API hands back its response, Anthropic does not store our prompts or Claude's responses at rest. The promise carries an exception: data can be stored where that is needed to comply with law or to combat misuse. Anthropic's zero data retention article on privacy.claude.com explains what is still retained under a ZDR agreement.

**What the abbreviation means.** A second arrangement, Enterprise Frontier Safeguards (EFS ZDR), is in beta. While it rolls out, a bare "ZDR" in Anthropic's documentation refers to Legacy ZDR, which is the one we have. Only the Enterprise Frontier Safeguards guide falls outside that reading rule.

**Where requests come from.** Front-end code cannot talk to the Claude API directly. A call from a web page to `api.anthropic.com` is a cross-origin (CORS) request, and the API rejects those requests for organizations with a ZDR arrangement. Browser features call our own back end, and the back end calls Claude.

**Which organization you use.** ZDR belongs to a single organization, not to the whole account. If you create a new organization for a prototype, it starts without ZDR even though it sits under the same account as ours, and our Anthropic account team has to enable ZDR for it. The same per-organization rule holds on Claude Platform on AWS and on Claude Models on Google Cloud (Anthropic managed).